Mei, an Owner of a museum's Claude Team organization, has just approved public link sharing for one exhibit guide and wonders two things: is the link now live, and did she open the door for everything else? She had used "Allow external sharing," the per-artifact exception that Owners on Claude Team and Enterprise plans can apply under Published artifacts in Organization settings > Artifacts.

Her approval grants permission, and the sharing itself is the next step for the curator who owns the artifact. That curator can now share the guide with anyone who has the link. Nothing else changes: External sharing, the organization-wide setting for link sharing, remains off for every other artifact in the museum's organization.